**The first block stopped being text after an MCP server joined**

Python code that grabs `response.content[0]` expecting an answer goes wrong once an MCP connector server has been added partway through a Claude Messages API conversation, which is in beta. Branching on `type` fixes it:

```python
for block in response.content:
    match block.type:
        case "text":
            print(block.text)
        case "mcp_tool_listing":
            print(block.mcp_server_name, [tool.name for tool in block.tools])
```

The cause is that every server whose tools the API fetched contributes a leading block of type `mcp_tool_listing`.